**Incident postmortem: a fallback model rejected every request carrying `inference_geo`**

*Summary.* A summarization service on the first-party Claude API, written with the Python SDK, sent its traffic to Claude Opus 5.6 with this call:

```python
response = client.messages.create(
    model="claude-opus-5-6",
    max_tokens=1024,
    inference_geo="us",
    messages=[
        {"role": "user", "content": "Summarize the key points of this document."}
    ],
)
```

The `inference_geo` parameter chooses where model inference runs: `"us"` for US-based infrastructure only, or `"global"` for any available geography. After hitting a rate limit, the service swapped the `model` value for a model from before Claude 4.6 and left the other arguments alone. Every fallback call came back with a 400 error.

*Cause.* Support for `inference_geo` begins with Claude 4.6. Earlier models reject any request that includes it. Without the parameter they work as usual and are billed at standard pricing.

*Alternatives discussed.*

- One engineer suggested retrying on Claude Opus 5.6 with `"global"` rather than changing models. That gives no extra headroom, because rate limits are shared across all geos. Both values draw on the same limits.
- Another suggested moving non-urgent work to the Batch API. The parameter is supported there, and each request inside a batch carries its own value, so `"us"` and `"global"` items can be submitted together.

*Cost finding.* On Claude 4.6 and later models, `"us"` is billed at 1.1x the standard rate for input tokens, output tokens, cache writes and cache reads alike, while `"global"` is billed at the standard rate. The team added this to its budget notes.

*Actions.* The fallback list now holds only Claude 4.6 and later models, and a test confirms that no request to an older model includes `inference_geo`.